**I've used `budget_tokens` with older Claude models for ages. Is "adaptive thinking" just a new name for that?**

They are two different modes. Extended thinking is the manual mode found on earlier Claude models, the one you know through `budget_tokens`. Adaptive thinking hands the decision to the model: it determines how much to think, and you steer it with the effort parameter. The practical difference is where control sits, with a token budget you set in one case and an effort level that guides the model's own choice in the other. Claude Mythos 5.1, for example, has adaptive thinking always on, with `high` as its default effort on the Claude API.